# Version note: two changes in Claude Code installer behavior

Installer output from Claude Code reads differently depending on the version involved. Two version boundaries are relevant to failed installs.

## v2.1.200: killed installs gained an explanation

Before v2.1.200, a terminated `claude install` step left the macOS/Linux install script exiting with only the shell's `Killed` line. From v2.1.200 the script adds `Installation was killed before it could finish` along with the exit code.

## v2.1.246: the approval dialog moved out of install and update

Organizations can apply server-managed settings to Claude Code, and some changes to those settings need security approval through a dialog. The dialog requires a terminal on stdin, the process's standard input.

Versions earlier than 2.1.246 attempted to display the dialog while `claude install` was running. That conflicted with piped installs. In the command below, stdin is the pipe from `curl`, so no terminal was available and the install ended with an error containing `Raw mode is not supported`:

```bash
curl -fsSL https://claude.ai/install.sh | bash
```

From v2.1.246, the approval is deferred. `claude install` and `claude update` proceed with the most recently approved settings, and the dialog waits for the user's next interactive session.

| Situation, with settings changes awaiting approval | Dialog during `claude install` | Piped install |
| :- | :- | :- |
| Before 2.1.246 | Attempted | Fails with `Raw mode is not supported` |
| 2.1.246 or later | Not shown | Runs with last approved settings |
| 2.1.246 or later, startup waits for the settings fetch | Still shown | Still fails |

The last row covers organizations whose startup configuration waits for the settings fetch, for instance through `forceRemoteSettingsRefresh`. For them the dialog continues to appear during both `claude install` and `claude update`.